A civil-engineering firm drafts bridge-inspection reports with one model that can ask another for guidance. The developer upgrades the drafting model from Claude Opus 5.5 to Claude Fable 5.2, leaves the consulting model on Claude Fable 5.1, and gets a 400 error.

This arrangement is the advisor tool, which is in beta. The model doing the work is the executor, and the one it consults is the advisor. A Claude Opus 5.5 executor accepts several advisors, including Claude Opus 5.5 and Claude Fable 5.1. A Claude Fable 5.2 executor accepts just two, Claude Fable 5.2 and Claude Mythos 5.2, and any other choice returns a 400 error.

The firm sets the advisor's `model` to `claude-fable-5-2` or `claude-mythos-5-2` in the same change as the executor's. Claude Mythos 5.2 is open only to organizations verified through Anthropic's verification programs.